**Q: Our company has a parent organization with several child organizations under it. Can one report show what each child spent on Claude?**

Yes. Run Get Cost By Dimension (`GET /v1/organizations/analytics/cost`, in beta) as the parent organization's report across its children and put `organization_id` in `group_by[]`. Each row's `group.organization_id` is then the UUID of the child organization that the usage belongs to, shaped like `12345678-1234-5678-1234-567812345678`. If you leave it out of `group_by[]`, the field is null.

The parent's report omits child organizations that have HIPAA readiness enabled, and if every child has it enabled, the request returns a 400 error. You need an API key with the `read:analytics` scope or an Admin API key.